Fixes for contentless `end_turn` replies from the Claude Messages API have an order. Step one removes text blocks that follow tool results. Only if that fails, and no async tool call is unfinished, does Python code add a fresh user turn:

```python
def handle_empty_response(client, messages):
    response = client.messages.create(
        model="claude-opus-5-6", max_tokens=1024, messages=messages
    )
    if response.stop_reason == "end_turn" and not response.content:
        messages.append({"role": "user", "content": "Please continue"})
        response = client.messages.create(
            model="claude-opus-5-6", max_tokens=1024, messages=messages
        )
    return response
```

That added message is called a continuation prompt.